After overriding the default beta header of an `ant` command with `--beta <header>`, a developer may want proof of what went out. The same wish arises for `Anthropic-Version` or for `Authorization`, the header that carries the API key. The `ant` CLI for the Claude API shows the headers as sent, on stderr and with the key redacted, when the command includes `--debug`. Running the agent listing this way displays all three headers.

```bash
ant --debug beta:agents list
```